A Claude Code user who opens the `/` menu can tell which skills an MCP server supplies, because those entries join a server name and a skill name with a colon. Skills from elsewhere appear under their usual names. This came with version 2.1.332 on November 25, 2026, which introduced skills from MCP servers in beta and listed them as `server:skill`.